Sam, a data engineer, wants sample input for a parser and plans to reuse an exported dashboard from the finance team, assuming it holds only layout and query text.

It holds more than that. The Compliance API's Download Code Artifact Content endpoint, called with `multi_file_format=zip` on a Claude Data dashboard (`claude_dashboards`), includes `files/_data.jsonl`: the dashboard's page, its queries, the rows that editors saved and saved query results, written as one JSON object per line. Records in this file can identify people, and the same is true of the file for a Claude Motion film (`claude_motion`).

A dashboard's saved query results are actual rows, fetched using one member's access to a data source. What Sam would be copying therefore reflects what that member could retrieve, so he should read the file before passing it around as a harmless sample.